**Q: Full list of types exported from Canopy's shared types file?**

The Canopy build plan in the archived repository `anthropics/riv2025-long-horizon-coding-agent-demo` has `shared/src/types.ts` export these types, each inferred from a Zod schema. The common group contains `IssueType`, `Priority`, `SprintStatus`, `StatusCategory`, `Pagination` and `ErrorResponse`. Projects get `CreateProject`, `UpdateProject` and `Project`. Issues get `CreateIssue`, `UpdateIssue`, `Issue` and `BulkUpdateIssues`. Sprints get `CreateSprint`, `UpdateSprint` and `Sprint`. Boards get `BoardColumn`, `Board` and `UpdateBoard`. Comments get `CreateComment` and `Comment`. Search gets `SearchQuery` and `SearchResult`. Canopy is the JIRA-like project management app that the plan specifies.